**Q: Our setup endpoint returns a tenant ID to Claude. Does that mean the customer's admin never has to type it anywhere?**

That depends on who issues the identity assertion, the signed JWT that Claude presents to your authorization server under Enterprise Managed Auth on Team and Enterprise plans. After express admin setup, your endpoint's `aud_tenant` value is handled in one of two ways:

- **Claude-issued assertions:** Claude fills in your tenant ID itself.
- **Identity provider-issued assertions:** the administrator has to enter the tenant ID in their identity provider.

For customers in the second group the manual step remains even after they click **Connect**. If your product uses a tenant ID, show it in each workspace's admin settings so administrators can copy it.